# Worked Example: Reading a Project Tag Value Response

An administrator at an eligible Claude Enterprise organization uses the beta Admin API for project tags (header `anthropic-beta: ce-project-tags-2026-10-09`) to add `Research` to a tag key's list. The Add Project Tag Value endpoint answers with `200` and a `BetaProjectTagValue` object. The dates and ID here are illustrative.

```json
{
  "archived_at": "2026-10-20T09:30:00.000Z",
  "created_at": "2026-10-12T14:05:00.000Z",
  "project_tag_key_id": "tkey_example",
  "type": "project_tag_value",
  "value": "Research"
}
```

**Start with the identifying fields.** `type` is always `project_tag_value`. `project_tag_key_id` carries the `tkey_` prefix and names the key that the value belongs to, and `value` holds the text.

**Next, read `archived_at`.** This field is `null` while a value is active. Here it holds an RFC 3339 datetime, so `Research` is archived.

**Explain why.** The key already had `Research` on its list. When the submitted text matches an existing value exactly and case-sensitively, the endpoint returns the existing value unchanged, and an archived value remains archived. The `200` status alone does not show that the value is active, which is why callers check `archived_at`.

**Finally, interpret `created_at`.** This RFC 3339 datetime marks when the tag key first had the value. Either of two events can set it: the value being added to the list, or the value being set on a project. The October 12 timestamp could reflect either one, and it predates the administrator's request.

Had the administrator sent `research` in lowercase, the text would not have matched the archived `Research`, because the comparison respects letter case.